**About a minute before running sessions stop**

On macOS, or on Linux when the background service is not installed, Claude Code sessions that are still running have roughly one minute left once `claude agents` is stopped with its background service. A notice warns about this, a behavior introduced by version 2.1.295 on October 8, 2026. The way to keep the sessions from stopping is to start `claude agents` again within that time.